**What does "operator-only authentication" actually mean?**

*I keep seeing this term while setting up Linked billing. Is it something I have to enable?*

It is already on, because it is the default. In Linked billing, a feature of the Claude Platform OAuth beta, operator-only authentication means that your operator service account can bill any linked customer without presenting that customer's access token. The request names the customer's user profile and sets `bill_to: "user_profile"` in `billing_policy`.

Since the customer's token plays no part, this route keeps working after that access token expires. You can turn it off later, once all customers' requests use their own access tokens.